An enablement lead is writing a one-page guide for new account executives whose team uses Gong alongside Claude. Before he drafts it, he needs a precise list of what the connection between the two exposes, with each name spelled exactly, so that nobody goes looking for something that isn't offered.

The Gong plugin's entry in the Claude marketplace names three tools:

```
ask_account
ask_deal
generate_brief
```

Two of them begin with "ask", one naming an account and the other a deal, and the third names a brief. That split lines up with how the listing describes the plugin, which it says helps teams ask questions and generate briefs from Gong AI OS data, as well as surface risks, objections, next steps and stakeholder context. His guide can therefore list `ask_account`, `ask_deal` and `generate_brief` as the Gong plugin's three tools.